Signing in with Claude is a Beta Service from Anthropic. That label means prerelease software, provided under the developer's agreement with Anthropic, such as the Commercial Terms of Service, together with the Service Specific Terms. While the beta lasts, the endpoints, the parameters and the behavior of the feature can all change. Anthropic also warns that signing in with Claude might not be suitable for production use.